**Organization policies as a precondition for EFS storage on Google Cloud**

Organization policies in Google Cloud determine whether the setup file for Enterprise Frontier Safeguards (EFS, in beta) customer-owned storage can succeed. Customer-owned storage keeps a workspace's Sealed Safety Data in a bucket in your own cloud account. Before you apply the file, confirm that the policies permit two separate things: creating the resources that the file defines, and giving Anthropic access to the bucket. An edited policy doesn't necessarily apply at once. It can need as long as 15 minutes to take effect.